**A JSON resource on an MCP server needs to become an uploaded file (Python)**

Sometimes the goal for a Model Context Protocol (MCP) resource such as `data.json` is an uploaded file with an ID, not text placed in a message. The Python application reads the resource through its own session (`mcp_client`), converts it to a file object, and passes that object to the upload method of an `AsyncAnthropic()` client.

```python
from anthropic.lib.tools.mcp import mcp_resource_to_file

file_resource = await mcp_client.read_resource(
    uri="file:///path/to/data.json",
)
uploaded = await client.files.upload(
    file=mcp_resource_to_file(file_resource),
)
print(uploaded.id)
```

The ID is on `uploaded.id`, and the Anthropic SDK converter is `mcp_resource_to_file`.